**Comparing vectors instead of words**

Different vocabulary does not have to mean different substance. Claude's summary of a contract may express the same obligations as an expert's reference summary in other terms. To measure that agreement, convert both texts into vector representations and calculate how similar they are, with cosine similarity as the frequent choice. The higher the result, the better the summary reflects the reference's meaning and context. Among metrics for evaluating legal summarization prompts on the Claude API, this one is called contextual embedding similarity.